**Q: I like the idea of asking Claude to go through a privacy policy for me, but how would I know its summary is right? I don't want to just take an AI's word for it.**

Set up the request so the answers can be checked. After listing your questions, add this instruction:

```
For each question, give me a short answer, and cite the specific language from the privacy policy.
```

It also helps to tell Claude to answer from that document only. Claude will cite its sources and tell you where to look.

The second half of the job is yours. Open the policy, find each quote Claude gave, and read the whole section around it, not only the quoted sentence. That reading is how you validate the answers.